A flashcard deck builder had 15 content blocks in its Claude conversation when a student's import added exactly 20 more. The developer had heard that Claude looks back 20 blocks for saved text, did the subtraction 35 − 20 = 15, and expected reuse. None happened.

The count is off by one. In prompt caching on the Claude Messages API, the lookback checks at most 20 positions for each breakpoint (a block marked with `cache_control`), and the breakpoint itself is the first of them. A breakpoint on block 35 therefore covers blocks 35 through 16. The entry that the previous turn wrote at block 15 sits one position outside the window, so there is no cache hit.

The app can keep each turn under 20 new blocks, or put a second `cache_control` on block 15, which opens another lookback window at that position.